# How to Run `/demand-received` and Find Its Output

The `/demand-received` skill belongs to the litigation-legal plugin in Anthropic's claude-for-legal repository, and it triages demand letters that a company receives.

**1. Start the skill.** It is intended for moments when a user says "we got a demand letter" or "triage this demand", or shares an incoming demand for evaluation. The command and its argument hint are:

```
/demand-received [path-to-incoming] [--slug=custom-slug]
```

**2. Know what it reads.** Along with the incoming document, the skill directs Claude to load two files:

```
~/.claude/plugins/config/claude-for-legal/litigation-legal/matters/_log.yaml
~/.claude/plugins/config/claude-for-legal/litigation-legal/CLAUDE.md
```

The first is the matter log, used for the portfolio cross-check. The second supplies risk calibration for the merit assessment, the dispute landscape (whether the sender is a frequent adversary), and demand-letter practice, meaning house tone and response defaults.

**3. Look for the results.** Claude is told to write the triage to `triage.md` and to copy or link the letter beside it:

```
~/.claude/plugins/config/claude-for-legal/litigation-legal/inbound/[slug]/triage.md
~/.claude/plugins/config/claude-for-legal/litigation-legal/inbound/[slug]/incoming.[ext]
```

**4. Choose the hand-off.** The next step depends on the user's decision, and there are four possibilities:

- If you create a matter, the work passes to `matter-intake` with fields pre-populated.
- If you respond with a counter-demand, it passes to `demand-intake`, also pre-populated.
- If you link the letter to an existing matter, `related_matters` is updated in the log.
- If the demand stands alone, no further action is taken.